External website embed is the second integration mode in the contact-center/web skill of the partner-built Zoom plugin, which sits in Anthropic's knowledge-work-plugins repository. The skill lists two patterns for putting Zoom Contact Center on an external site. One is the Campaign SDK and web scripts, which it calls the `zoomCampaignSdk` pattern. The other is the video client initialization pattern.